Among the platforms where Claude responses can be streamed, one carries a caveat about format: plain server-sent events are not what it sends. That exception is the `bedrock-runtime` endpoint of Amazon Bedrock, where streaming is nonetheless stable. Teams choosing a platform can also rely on stable Messages API streaming through Microsoft Foundry, Claude Platform on AWS, Amazon Bedrock, the Claude API, and both Google managed and Anthropic managed Claude Models on Google Cloud.